**A note to a new teammate about the history store**

Welcome. The module you are inheriting looks stricter than it needs to be, so here is the reasoning.

Our support assistant runs on the Claude API with a model that has preserved thinking, meaning the API checks that the conversation before a replayed `thinking` block has not changed. We want to summarize old turns in the background and retain the recent tail, without rewriting history. On-demand compaction is the append-only way to do both: the server turns the messages of an earlier request into a signed `compaction` block.

It is a beta. The request body gets `"compaction": {"type": "summarize"}`, and the beta header value is `compact-2026-09-04`. Our client attaches that header to the compaction call and to every subsequent call that carries the block, so please do not scope it to the first call alone.

You will notice that the store records the `messages` of each request we send. A compaction request must reuse one of those lists exactly. An arbitrary slice is unsafe for two reasons. The turns we keep must come immediately after the summarized ones, and the first kept message must not be one that the API would merge into the last summarized message, which happens when they share a role or when the kept message has `role: "system"`.

You will also notice that the store has no update or delete method while a summary is pending. Customers keep chatting during that time, and each new turn goes out against the complete, uncompacted history. Appending is fine. Changing anything that was already sent is not allowed.